When the performance review cycle comes around every half, the person who administers it benefits from having the framework, instructions and memory remain attached to the work. In Claude Cowork, the way to get that is to take the working folder that holds the cycle documents, for instance People/perf-cycle, and create a project from it.